**Someone told me Otter is meant to work as a home for a company's spoken knowledge, and that it feeds other systems too. Is that how it's described?**

Yes, on both counts. Anthropic's case study calls Otter, the AI Meeting Assistant, the living knowledge hub for all of an organization's meetings. It says Otter continuously captures critical context across teams and actively syncs real-time conversation insights to key business systems. The benefit it claims is that organizations stay current, learn from live interactions and make better-informed decisions. Richard Tasker, Director of Product Management at Otter, summed it up in one line: "Our institutional knowledge, our spoken knowledge, is inside of Otter."